**Q: I've run a few platform rollouts and I'm drafting the project plan for offering Enterprise Frontier Safeguards on Claude Platform to our customers. What line items belong under "organization setup"?**

Three: terms, bucket, and workspaces. That's the scope of the "Set up your organization" guide for companies that serve Claude to their own customers, found at `https://platform.claude.com/docs/en/manage-claude/enterprise-frontier-safeguards/platforms-set-up`. Schedule the block a single time, because this Enterprise Frontier Safeguards (EFS) setup is done once.

Note in the plan that EFS is a beta feature, offered under your agreement with Anthropic. A company with no customers on Claude takes a different path, "Set up Enterprise Frontier Safeguards on Claude Platform", and one whose customer traffic runs on another platform begins with "EFS availability".